A dog groomer has run ads for months and wants to move money toward whichever campaign brings in bookings. Her account, it turns out, has no pixel and no conversion event, so nothing records what happens after a click.

For accounts like hers, the ad-manager skill in Anthropic's Small Business plugin says clicks are the only signal. Claude should tell her plainly that nobody, neither Claude nor the platform, can say what the ads produced. Comparing cost per click across campaigns is possible, but it shows which creative got attention and nothing more.

The skill then has Claude offer the tracking fix as the first recommendation, ahead of any budget change. Its reasoning is "Tracking before optimization; otherwise every later recommendation rests on nothing."